**My reviewer says my Claude streaming loop ignores errors**

*The pull request streams from the Claude API with the Go SDK. I call `stream.Next()` and `stream.Current()`, and I don't see an `err` to handle in either call. What did I miss?*

You missed `stream.Err()`. With a stream from `client.Messages.NewStreaming`, the error check comes after the `for stream.Next()` loop has ended, so add it directly below the closing brace:

```go
stream := client.Messages.NewStreaming(ctx, params)
defer stream.Close()

for stream.Next() {
    event := stream.Current()
    _ = event // process the event
}
if err := stream.Err(); err != nil {
    log.Fatal(err)
}
```

Reaching the end of the loop doesn't tell you the stream succeeded. Treat the response as good only when `stream.Err()` returns nil.